**Briefing: Anthropic's "Claude for Legal teams" Webinar**

*What it is.* "Claude for Legal teams" is an Anthropic webinar, available on demand, about using Claude Cowork for legal work. It covers two kinds of users, in-house legal teams and law firms, and shows how they are using Cowork across three areas: contract review, drafting and day-to-day document work.

*Who presents.* The featured speakers all come from Anthropic. Maggie Russo works in Applied AI, Mark Pike is Legal Counsel, and Grace Stewart works in GTM (go-to-market).

*What is demonstrated.* The session includes a hands-on demo in which Claude Cowork works through real legal documents. Four tasks are named for the demo:

- redlining, which means marking proposed changes in a document's text
- extraction, which means pulling specific information out of a document
- comparison, which means identifying how documents differ
- drafting, which means producing new text

*Anthropic's position on Cowork's role.* The webinar page places Claude Cowork at the first-pass review, the initial read of a document. In Anthropic's words, Cowork handles that stage "so your team's time goes to the calls that actually need a lawyer." This is Anthropic's own description of where the product belongs in a legal workflow: the first pass goes to Cowork, and the team's time goes to the decisions that call for a lawyer.